If a user pauses longer than 5 minutes, a message thread (beta) on the Claude Messages API expires and the next continue request gets a 404 with `thread_not_found`. Code built on the SDK thread helper (`client.beta.messages.thread` in Python and TypeScript) needs no recovery step of its own at that point: the helper resends the entire conversation a single time. Two other errors, `thread_continue_in_flight` and `thread_already_continued`, set off the same one-time replay.